**Four mistaken beliefs about caching and pre-warming on the Claude Messages API**

Prompt caching stores a prompt prefix at a `cache_control` breakpoint. Pre-warming fills that cache in advance with a `max_tokens: 0` request, which returns no generated content.

**"`cache_control` belongs inside a tool's schema."** It is a top-level key of the tool object, a sibling of `name`, `description` and `input_schema`. Nor does each tool need it. In a `tools` array listing `get_weather` and then `get_time`, adding `"cache_control": {"type": "ephemeral"}` to `get_time` alone caches both.

**"A warm-up can keep the forced tool choice from production."** Forcing a tool call requires output, and a zero-token request has no room for any. With `tool_choice` set to `{"type": "tool", ...}` or `{"type": "any"}`, the pre-warm comes back as an `invalid_request_error`.

**"Thinking and output format settings are ignored when nothing is generated."** They cause a rejection. Extended thinking (`thinking.type: "enabled"`) and structured outputs (`output_config.format`) each imply output, so a `max_tokens: 0` request carrying either one fails with `invalid_request_error`. A pre-warm whose thinking configuration or `output_config.effort` differs from the follow-up requests has its own risk: those values are rendered into the prompt, and the entry may never be hit.

**"Sparse traffic means pinging the API all day."** The default cache has a 5-minute lifetime and needs a pre-warm at least every 5 minutes to stay warm, but it is not the only duration. When user requests are spaced further apart, the 1-hour cache duration is the one to use.